Kenji pushed a new version of his team's plugin, submitted it to the Claude directory, and assumed it was sitting in a queue. Three days later nothing had moved, and his manager asked who was holding it up.

When he opens the plugin from **Submissions** in the Claude directory developer portal at claude.ai/directory/manage, the status reads **Needs changes**. For a plugin bundle, that status covers two situations: the newest version didn't pass, or the scanner couldn't fetch or accept the plugin. In either one, the developer acts next, so the submission was waiting on Kenji.

He doesn't have to guess at the cause, because the plugin's page names what to change. He reads it, pushes a fix, and resubmits.